**Q: Cloud environment, Claude Managed Agents, SDK session tool runner. The agent uses `bash` and `write`, so the runner needs those handed to it as well, right?**

No, and doing so is dangerous. On a cloud environment, never give the agent toolset (`agent_toolset_20260401`, which includes `bash` and `write`) to the session tool runner. Anthropic already runs `bash` and the file tools on the session's container, and registering the toolset would make the sandbox's commands run on your machine too.

The runner, a helper in the Python, TypeScript and Go SDKs, is there to execute custom tools, the ones your application handles. Give it every custom tool that this client answers, and leave the built-in toolset out.